Amara is about to walk her team through two pages on a call and plans to jot several notes to Claude as she goes, without answers appearing mid-discussion. The pages are Claude Code artifacts, live web pages her session published to claude.ai, and in Claude Code v2.1.228 or later Claude can reply to her comments on its own when her permission mode allows it.

For a short break, she presses Ctrl+C once at an idle, empty prompt. Claude pauses replying on every artifact the session is watching. The pause is temporary: replies start again after she sends her next message, so she holds off on messaging the session until the call ends. To stop replies on a single artifact for longer, she would stop its task in `/tasks` instead.